Comparing Search Console performance across devices, countries and locales carries two risks: a shift in the traffic mix can be misread, and a language can be inferred from a country. The Google Search Console – Automations.app plugin, listed in the Claude marketplace on claude.com, describes a skill that makes this comparison without doing either. Its identifier is `gsc-device-country-segments`.